**We used to be self-serve on the Claude API and changed our address by editing the card. Now we have a paid API contract. Same process?**

The process is different on a contract. Customers on paid Claude API contracts can update the billing address directly in the Claude Console, under Settings > Billing > Billing Addresses. Editing the card is the method for self-serve API accounts in usage tiers 1-4, where the billing address is tied to the payment method. When you fill in the address, use the primary place of business that receives the product, because Anthropic calculates the taxes on your Claude purchases from the billing address.